**Reviewer's Questions for a Draft Initiation Report**

A reviewer can test a draft against the firm rules in the report template of the initiating-coverage skill, part of the equity-research plugin in Anthropic's anthropics/financial-services repository. Each question below pairs a rule with the fix it implies.

**Does the draft have enough charts?**
The target is 20-30+ throughout the report. A draft with fewer than 20 falls short of it.

**Are charts collected on pages of their own?**
If so, move them. The template states as a critical principle that charts "should be embedded within text sections, NOT grouped on separate pages."

**Is any page pure text?**
Only the table of contents is exempt. Every other page should carry at least one chart or table.

**Does the peer table stop after the company rows?**
Then it is incomplete. The "Comparable Companies Analysis" must have two parts, with data for the peers and the covered company in Part 1 and a statistical summary in Part 2.

**Is the football field drawn correctly?**
The football field is the chart that sets the valuation methods side by side. It must use horizontal bars running from each method's low to its high, covering discounted cash flow (DCF) analysis, next-twelve-months (NTM) trading comps and precedent transactions. Check for a distinct color per bar, a vertical line at the current stock price, and the overall range.

**Are all required disclosures present?**
Count five: analyst certification, important disclosures, company-specific disclosures, legal entity disclosures and other regulatory disclosures. A missing item needs to be added.